**Initializing the Zoom Cobrowse SDK in JavaScript**

To get an object that can start a cobrowse session, pause screen sharing or listen for events, JavaScript code initializes the Zoom Cobrowse SDK with a `config` object that holds options such as `sdkKey` and `token`. The Zoom plugin's Cobrowse SDK API reference, part of Anthropic's `knowledge-work-plugins` repository, gives the initialization as a single line:

```javascript
const cobrowse = new ZoomCobrowse(config);
```

The constructor that receives the config is named `ZoomCobrowse`.